Ines looks after the AI setup at a freight company. Months ago someone blocked a website for Claude's sessions, and she wants to look at that rule and then get rid of it.

In Anthropic's beta Claude Tag API, such a rule is a Bundle Domain, an entry through which a Bundle allows or blocks requests in the sessions that can use that Bundle. Get Bundle Domain returns one of them, and Delete Bundle Domain uses the same path to remove it:

```http
GET /v1/organizations/claude_tag/bundles/{bundle_id}/domains/{domain_id}
DELETE /v1/organizations/claude_tag/bundles/{bundle_id}/domains/{domain_id}
```

Ines should not assume that deleting the block automatically opens the site. Once the Bundle Domain is deleted, the requests that it allowed or blocked are decided by whatever else covers them.